An empty `scores` object paired with a short string is how a hillclimb `state.json` (claude-api skill, schema v2) represents a repetition that did not end `'ok'`. The string lives in the `status` field of that repetition's `RepResult` record, with `'truncated'` as one possible value. Successful repetitions look different: they have metric values and no `status` key at all. In the array below, the first entry finished `'ok'` and the second did not.

```json
[
  { "scores": { "correct": 1 } },
  { "status": "truncated", "scores": {} }
]
```